**Q: What NTFS rights do allowRead and allowWrite map to in srt on Windows?**

In Anthropic Sandbox Runtime (srt) on Windows (alpha), each list becomes an inheriting ALLOW ACE (access control entry). `filesystem.allowRead` gives `READ|EXECUTE`. `filesystem.allowWrite` gives `MODIFY`, meaning `READ|WRITE|EXECUTE|DELETE`, so the sandboxed process can create, modify and delete files inside the working tree.

One right, `FILE_DELETE_CHILD`, is withheld from the write grant. srt does this as defense-in-depth for its deny stamps, the DENY ACEs it writes for `filesystem.denyRead` and `filesystem.denyWrite`. The withheld right is not a guard on the root of the tree.